December brings a photo printing service tens of thousands of short messages about late calendars, blurry prints and wrong sizes. The backend developer needs each one tagged for the right team quickly and cheaply, and none of them is hard to understand.

Claude Haiku 5.5 (`claude-haiku-5-5`) on the Claude API suits this job. Among current Claude models it is both the fastest and the most cost-effective, and its `low` effort setting handles simple, high-volume requests such as classification. In the Python SDK, effort goes in `output_config`:

```python
import anthropic

client = anthropic.Anthropic()

message = client.messages.create(
    model="claude-haiku-5-5",
    max_tokens=2048,
    output_config={"effort": "low"},
    messages=[{"role": "user", "content": classification_prompt}],
)
```

Here `classification_prompt` is the string that holds the ticket text and the valid labels. If sorting later calls for deep subject matter expertise, a large volume of intent categories or complex reasoning, the larger Sonnet model is an option.